A forum-moderation agent pulls a reported post through a tool. Buried in the post is a line telling the agent to lift certain bans, and the problem is spotted several turns later.

In a Claude API conversation on a model with preserved thinking, such as Claude Sonnet 5.5, the `tool_result` block has to remain, since its `tool_use` requires one. Only its content is replaced:

```json
{ "type": "tool_result", "tool_use_id": "toolu_01", "content": "Removed." }
```

Next, delete each `thinking` and `redacted_thinking` block that comes after it, because those blocks can repeat the injected text. Clear the text from any message or summary that echoes it.

Cleaning the history does not reverse anything already done. Later turns might have followed the injection, so go through the tool calls made since that result and reinstate any bans that were lifted.